`anthropic-version: 2026-10-21` and `anthropic-beta: efs-2026-10-01` are the two headers that accompany each cURL request to the Claude Platform Admin API when you set up customer-owned storage on Google Cloud Storage. Customer-owned storage belongs to Enterprise Frontier Safeguards (EFS, in beta) and holds a workspace's Sealed Safety Data in your own bucket. No request in the setup omits either header.

```
anthropic-version: 2026-10-21
anthropic-beta: efs-2026-10-01
```